# Troubleshooting: the Claude Admin API won't accept a project tag value

**Applies to:** project tags in the Admin API (beta, header `ce-project-tags-2026-10-09`). A project tag is a tag key plus a value on a Claude project.

**Symptom:** You can't set a value on a project or add it to a tag key's list.

**1. Compare the spelling.** Each name in `tags` has to equal a tag key's `key` exactly, so `Team` doesn't match `team`. Values get the same exact, case-sensitive comparison. Text that looks identical but uses two Unicode forms is treated as two values.

**2. Inspect the characters.** A valid value is 1–256 characters long, and spaces and commas inside it are fine. Look for leading or trailing whitespace and for an `anthropic:` prefix in any capitalization, since both are forbidden. Tabs, line breaks, other control characters, and invisible characters are forbidden too. Zero-width spaces and the joiners inside combined emoji fall into that last group.

**3. Check whether the tag key is archived.** An archived key can't receive additions to its list, and no project can be given a new value for it. Removing its value from a project still works.

**4. Check whether the value is archived.** Such a value can't be set on a project that lacks it. This remains true after an owner switches the key to **Any value**: the key retains its list and keeps refusing the archived entries, although the API no longer returns that list.

**What archiving doesn't cause:** Existing tags stay on their projects and are still returned by the API. Resending a value that the project already has always succeeds and changes nothing, even when the key or the value is archived.